Before closing a change ticket, Sofia needs proof that the restrictions she just deployed work. She added `permissions.deny` rules for Claude Code Remote, the MCP server that Anthropic's control plane attaches to cloud sessions, in her company's Claude Code self-hosted environment (public beta on Team and Enterprise plans). Her first idea was to coax Claude into calling a forbidden tool and watch for an error.

A simpler check exists. Sofia starts a session on the environment and asks Claude to list its MCP tools. Claude Code removes a denied tool from Claude's context, so anything her rules cover is absent from the answer. If she denied `add_repo` under all three of the server's names, for example, that tool shouldn't be in the list.